**Q: Came back to Claude Code today and it says my Claude session has expired. How do I get going again?**

Sign in again. The complete message includes the command that you need:

```
Your Claude session has expired. Sign in again to continue (claude auth login).
```

Run it:

```bash
claude auth login
```

After you finish signing in, you can continue working in Claude Code. The message concerns your sign-in to Claude, which has lapsed, and the fresh login through `claude auth login` is the step that it asks for.